In a Claude Code cloud session, the first turn of a new conversation can begin without waiting for the local (stdio) MCP servers that belong to plugins synced from claude.ai. Version 2.1.304 shipped this improvement on October 19, 2026, with one exception. A server that the first turn should still wait for has to set `alwaysLoad: true`.